**A buyer on Etsy just messaged asking if their parcel is lost. Can Claude help me write back with the actual status?**

With the Order Management for Etsy plugin, yes. Its `where-is-my-order` skill answers an Etsy buyer who asks where the order is, when it ships or whether it is lost, and it uses the real order status to do so. A message about a possibly lost parcel falls within that. The skill is meant for when a seller gets a delivery question or wants a reply about a late parcel. The plugin is listed in the Claude marketplace on claude.com.